`event_deltas[]` is the query parameter that enables response previews on a Claude Managed Agents (beta) stream, and its name ends in `[]`, which is a shell glob pattern. Quote the URL whenever the request is built in a shell. Percent-encoding the brackets as `%5B%5D` also works:

```text
'/v1/sessions/{session_id}/events/stream?event_deltas[]=agent.message'
/v1/sessions/{session_id}/events/stream?event_deltas%5B%5D=agent.message
```